An organization that configures Claude Desktop on third-party (3P) through a managed profile, with no `bootstrapUrl` set in it, puts `inferenceCredentialKind: "interactive"` in the profile pushed to devices so that sign-in for the LLM gateway works. When the key is absent from the configuration in use, the app reports `no credential configured for provider "gateway": set inferenceCredentialKind or one of the credential fields`. Setups that use a bootstrap server supply the key in the bootstrap response instead.